An advertiser with a brief and no campaign yet can have the campaign built for one of five platforms: LinkedIn Ads, TikTok Ads, Microsoft Advertising, Meta Ads or Google Ads. Nothing is applied until the advertiser has been shown a preview of the change and has confirmed it. This is how the Claude marketplace listing describes campaign building in the Opus Growth plugin.